It is late on a Friday, and Fatima, the on-call site reliability engineer at a media company, has been asked to switch off one workload identity federation rule for one workspace. She has a terminal and wants a single command.

The Claude API's beta Remove Federation Rule Workspace endpoint can be called with curl:

```bash
curl https://api.anthropic.com/v1/organizations/federation_rules/$FEDERATION_RULE_ID/workspaces/$WORKSPACE_ID \
    -X DELETE \
    -H 'anthropic-version: 2026-10-21' \
    -H "Authorization: Bearer $ANTHROPIC_API_KEY"
```

Fatima sets `FEDERATION_RULE_ID` to the rule's ID and `WORKSPACE_ID` to the workspace's ID. Despite its name, `ANTHROPIC_API_KEY` must hold an OAuth access token with the `org:admin` scope, obtained from `ant auth login --scope org:admin` or a workload identity federation rule. Admin API keys are not accepted. The command suits rules whose `oauth_scope` is `workspace:developer` or `workspace:inference`; other scopes may need a Console session.